**New to agents here. I ask Claude politely for improvements and get a nice list of ideas, but my code never changes. Is something broken?**

Probably nothing is broken, and the wording is the likely cause. Current Claude models, including Claude 4.6 and later, are trained for precise instruction following and benefit from explicit direction to use specific tools. Ask for suggestions and Claude will sometimes give exactly that, even when you meant for it to edit.

Less effective when you want edits:

```text
Can you suggest some changes to improve this function?
```

More effective, because Claude will make the changes:

```text
Change this function to improve its performance.
```

```text
Make these edits to the authentication flow.
```

State the action you want performed, and Claude implements it.